**In what order should I troubleshoot a too-quiet Claude Fable 5.1 agent? My instinct is to pile on instructions.**

Adding instructions is the last step. First, confirm that the client requests progress updates: the `thinking` blocks carrying them are empty under the default `thinking.display` of `"omitted"`. Use `"summarized"`, or `"updates"` (beta, header `thinking-display-updates-2026-08-18`). Second, delete system prompt lines that suppress narration, such as "hold all findings for the final response." Third, if human-in-the-loop work like pair programming needs more, add a short line stating when to write and what to include:

```text
Before you start, say in a line what you're about to do; brief updates while you work help the user follow along. Close with a short recap that stands on its own — what you found, what you did, and what's next — so a reader who only sees the last message has the full picture.
```